**Matching Claude's GitLab permissions to the work**

Creating issues, posting review comments and acting on pipelines demand more permission in GitLab than reading code or browsing issues and merge requests. An admin setting up Claude Tag should therefore decide first what Claude is meant to do, then pick the lowest level that allows it. The setting in question is the GitLab role granted to Claude's account, because GitLab API calls succeed or fail according to that role.